A math tutoring app has a "think harder" switch for tough problems. The developer wired it to the effort setting, but the reasoning looks about as deep with the switch on as with it off.

The app's Claude API requests use extended thinking, the deprecated mode with thinking type `"enabled"` and a fixed budget. In that mode, `budget_tokens` is what sets the depth of thinking. When changing effort doesn't change the thinking, the value to adjust is `budget_tokens`.

On Claude Opus 4.5 (`claude-opus-4-5-20251101`), effort shapes the whole response and works together with the budget.

The switch is best applied per conversation. The budget is part of the cached prompt, so changing it partway through makes cached messages miss.